# Design note: a thread dashboard for multiagent sessions

This dashboard displays the threads of a multiagent session in Claude Managed Agents (beta). The primary thread belongs to the agent that the session runs, and the other threads are child threads.

**Adding rows.** A row is created on `session.thread_created`. The event includes `workflow_run_id`, which holds the run's ID when the thread belongs to a workflow run. For every other thread it is `null`, surfaced as `None` in Python, `nil` in Ruby, `Optional.empty()` in Java and `""` in Go. Rows with an ID are grouped under their run.

**Status badges.** The primary stream is the feed for badges, because multiagent sessions cross-post child-thread transitions to it. Every session also emits `session.thread_status_running` for its primary thread.

- `session.thread_status_running`: the thread began executing.
- `session.thread_status_idle`: the turn is finished and the thread awaits input. The badge shows `stop_reason`.
- `session.thread_status_rescheduled`: a transient error occurred and the retry is automatic.
- `session.thread_status_terminated`: the thread accepts no more input.

**Termination is drawn in a neutral color.** An unrecoverable error is one cause, and archiving is another. An advisor thread terminates when its consultation ends, and the server itself archives the threads of a workflow run.

**Message arrows.** Direction depends on which thread's stream carries the event. `agent.thread_message_sent` points away from that thread, and `agent.thread_message_received` points toward it. On the primary thread, an outgoing arrow is a task or follow-up for another agent, and an incoming arrow is a report or question from one.